`ANTHROPIC_ENVIRONMENT_KEY` grants access to every session in a self-hosted Claude Managed Agents environment, the kind where tool execution runs on infrastructure you control. Because of that reach, an orchestrator that launches one container per session never injects this key into those containers. The worker inside authenticates with `ANTHROPIC_WORK_SECRET` alone, the credential tied to its single session. Running on the secret by itself requires `ant` CLI 1.32.0, Python SDK 1.5.0, TypeScript SDK 0.125.0 or Go SDK 1.72.0, or any later release of these.